Getting an unattended Terraform run onto the Claude API with the Anthropic Terraform provider takes four steps. First, create a service account, an issuer and a rule for Workload Identity Federation. Second, have the job save its workload identity token to a file; the guide for your identity provider shows where the token comes from. Third, record the rule, service account, organization and token file in a federation profile, stored in the configuration directory as, for example, `configs/deploy.json`. Finally, set `ANTHROPIC_PROFILE` to the profile's name, which here is `deploy`.